**Questions and answers on the Playground plugin's data-explorer template**

The Playground plugin for Claude Code makes playgrounds, which are single HTML files that combine controls, a live preview and a prompt the user copies back into Claude. The data-explorer template guides playgrounds for data and query building.

*How should a user pick tables, columns or HTTP methods?*
With clickable cards or chips, which the template recommends whenever the user selects from available items.

*What handles options that are either on or off?*
A toggle does. Showing descriptions and including a header are the template's two examples.

*How does the preview get its colors?*
It uses `<span>` tags with a color class per token type. In the example function, chained regex replacements tag SQL keywords as `kw`, table names as `tbl` and quoted strings as `str`, and the result becomes the `innerHTML` of the `preview` element:

```javascript
function renderPreview() {
  const el = document.getElementById('preview');
  // Color-code by token type
  el.innerHTML = sql
    .replace(/\b(SELECT|FROM|WHERE|JOIN|ON|GROUP BY|ORDER BY|LIMIT)\b/g, '<span class="kw">$1</span>')
    .replace(/\b(users|orders|products)\b/g, '<span class="tbl">$1</span>')
    .replace(/'[^']*'/g, '<span class="str">$&</span>');
}
```

*What makes the copied prompt usable on its own?*
Schema context does. The template tells Claude to put table names and column types into the prompt output so that it is self-contained.

*Is the template limited to SQL?*
No. Its example topics also include a regex builder with sample strings, match groups and live highlight; a cron schedule builder with a visual timeline, interval and day toggles; and a GraphQL query builder with type selection, a field picker and nested resolvers.